The tool runner's automation in the Claude SDKs (beta) stops short of async tools. An async tool is one whose slow call receives an immediate answer of `status: "running"`. Because the runner has no support for this pattern, an agent on the Messages API that relies on it cannot use the runner, even though the runner is otherwise the default for custom-tool agents. Such an agent needs a loop written by hand.